**Uploaded or guided: how the OneSignal plugin treats each credential**

In the OneSignal plugin for Claude Code, the credentials skill sits in the middle of a three-skill sequence: setup comes first, credentials second and verify last. Its job has two parts. It walks the user through the console steps for Apple APNs keys, Firebase Cloud Messaging (FCM), web push, email DNS records and SMS senders, and afterwards it uploads the keys that it is able to upload.

The plugin's marketplace listing separates the items the skill uploads to OneSignal from those for which it offers guided setup:

| Item | What the credentials skill does |
|---|---|
| APNs .p8 key (Apple) | Uploads it to OneSignal |
| Firebase FCM service-account JSON | Uploads it to OneSignal |
| Web Site URL | Uploads it to OneSignal |
| Safari certificates | Guided setup |
| Email SPF/DKIM/DMARC DNS records | Guided setup |
| SMS sender registration | Guided setup |

The top three rows are a key file, a JSON file and an address that the skill can pass to OneSignal on the user's behalf. For the bottom three, the listing describes guidance. The table also shows that the skill reaches beyond push notifications, since it covers email and SMS configuration as well.

Two plugin-wide practices stated in the listing apply to this stage too. Secrets stay in environment variables, and any edit to a file appears first as a diff that awaits the user's approval.